`bootstrapEnabled` ("Use bootstrap config") is a boolean key in Claude Desktop on 3P, available since version 1.10628.0, with a default of `true`. While it is on, the app fetches settings from the bootstrap config URL (the `bootstrapUrl` key) at launch and applies them. Turning it off skips the fetch but keeps the URL saved. It can be set only in an MDM profile or the local configuration file.

```json
{ "bootstrapEnabled": false }
```